"It looks polished, but it doesn't look like us." That was the founder's reaction when Devon, a sales lead at a bike-rack manufacturer, showed a pitch deck that Claude had built from a single prompt.

Nothing had gone wrong. Claude can produce a good deck or screen from a prompt with no setup at all. It hasn't seen Devon's brand, though, so it falls back on its own defaults, and the result doesn't resemble the company.

What Devon lacks is a design system, the Claude feature that records a company's design decisions once so that Claude can reuse them. With one, Claude uses the company's colors and type. He can start it from the message box: open the + menu, choose Design system, then New design system. The feature is in beta on Pro, Max, Ultra, Team and Enterprise plans, and the Free plan doesn't have it.